Claude Opus 4.7 introduced the tokenizer that Anthropic describes as current. On that tokenizer, 1M tokens corresponds to roughly 555k words, or about 2.5M Unicode characters. Models that came before it pack more words into the same count: about 750k words per 1M tokens, with 200k tokens equal to roughly 150k words. All of these conversions are approximate.